**The two-server pattern in Zoom Meeting SDK Web samples**

The two-server pattern is the development setup that, according to the zoom-meeting-sdk-web skill, the official Zoom Meeting SDK Web samples use. It exists because the COOP/COEP isolation headers (`Cross-Origin-Opener-Policy` and `Cross-Origin-Embedder-Policy`) can break navigation. The main app runs on port 9999, serves index.html with no isolation headers, and proxies `/meeting.html` to a second server. That meeting server runs on port 9998 and serves meeting.html with the isolation headers and SharedArrayBuffer support.

```javascript
proxy: [{
  path: '/meeting.html',
  target: 'http://YOUR_MEETING_SERVER_HOST:9998/'
}]
```